**I keep seeing micro1 cited as an AI recruiting success. What numbers did it actually report with Claude?**

Anthropic's micro1 case study reported these headline results for micro1's work with Claude. First, micro1 conducted over 3,000 AI interviews per day. Second, it reduced recruitment costs by 85% compared to traditional methods. Third, it achieved 5x higher human interview pass rates. micro1 is a recruiting company whose platform uses Claude to run technical interviews, so these figures cover interview volume, cost and how often candidates pass interviews with people.